An appliance repair shop receives a harsh review claiming the technician was late and the parts took too long. The owner has records showing otherwise and wants to lay them all out in her public reply.

The review-reputation skill in Anthropic's Small Business plugin tells Claude not to argue with a reviewer in public. The audience is the next customer reading the exchange, who is deciding how the business behaves when provoked, and even a correct, well-evidenced rebuttal loses that reader. The skill's bad example is: "Our records show the technician arrived within the scheduled window and our policy clearly states parts orders take 5-7 business days."

Claude is told instead to correct one factual point, offer a real contact route, and stop. The whole reply stays under 60 words.